# Worked example: a Claude Enterprise customer with a discount adopts Claude Models on Google Cloud (Anthropic managed)

A logistics company has a Claude Enterprise organization, an existing discount and two Google Cloud projects, `routing` and `invoicing`. It wants both projects to call Claude Models on Google Cloud (Anthropic managed). The plan below puts the work in order.

**Before anything is clicked.** The company contacts its Anthropic or Google Cloud account representative about the discount. This comes ahead of all setup steps, because a discount can't be applied to usage that has already happened.

**Setting expectations about the organization.** Staff assumed the Claude Enterprise organization would be linked to `routing`. Setup doesn't do that. It creates a new Anthropic organization for the Google Cloud project, separate from any the company has, and opening the Claude Console from Google Cloud signs a person in to that new organization.

**The purchase.** The engineer leading the work lacks permission to purchase in Google Cloud Marketplace on the billing account, so a colleague who holds it takes over. That colleague finds the **Claude Models on Google Cloud (Anthropic managed)** listing, clicks **Subscribe**, completes the purchase flow, returns to the listing and clicks **Manage on Console** to reach the Claude page in the Google Cloud console.

**The resulting schedule.**

| Step | `routing` (first) | `invoicing` (added later) |
| --- | --- | --- |
| 1. Subscribe in Marketplace | Yes | Not repeated |
| 2. Enable the two services | Yes | Yes |
| 3. Set up the Anthropic organization | Yes | Yes |
| 4. Open the Claude Console and copy the workspace ID | Yes | Yes |

The second project starts at step 2 and continues through step 4, with each step carried out in `invoicing`.